In November 2026, an ecologist inherited a colleague's Linux desktop that already had the Claude Science desktop app on it. He didn't know how to get it running.

The Linux version starts from the terminal. Where it's already installed, the command is:

```bash
claude-science serve
```

On first launch it prints a local URL right away, and on Linux the app opens in a browser tab. The URL appearing doesn't mean setup is finished, because the app then continues setting up its starter Python and R environments. Before starting, the machine needs the sandbox dependencies, bubblewrap 0.8.0 or later and socat.

The desktop app has since closed. Standalone access ended December 16, 2026 (January 8, 2027 for Enterprise), the app is no longer offered for download, and Claude Science is now in Claude.